**Where did `/allowed-tools` go in Claude Code?**

*My notes say to manage tool access with `/allowed-tools`, keep `allowedTools` in `.claude.json`, and change options with `claude config`. Is that still right?*

Those notes describe Claude Code before version 1.0.7, released June 2, 2025, which changed all three things. The `/allowed-tools` command was renamed to `/permissions`. The `allowedTools` and `ignorePatterns` entries were migrated out of `.claude.json` and into `settings.json`. And the `claude config` commands were deprecated in favor of editing `settings.json` directly.

Update your notes to use this command in a session:

```
/permissions
```

For configuration changes, edit `settings.json` instead of reaching for `claude config`.